Rootly is a connector listed in the Claude marketplace at claude.com/marketplace/plugins/rootly-connector. Its listing describes its job in one line: "Connect AI agents to Rootly for incident management, on-call, and reliability data." The connector is the Rootly MCP server, which gives agents access to the Rootly incident management platform. The marketplace page carries an "Add to Claude" link, which opens in a new tab.